**Does it matter whether I use the `ant` CLI or the Anthropic SDK when enabling a Claude beta on Amazon Bedrock?** *I want to prototype in the terminal, then move to code.*

The mechanism is identical for both. On Bedrock's `bedrock-runtime` endpoint, the CLI and the SDK each call AWS's InvokeModel API, and InvokeModel takes its list of betas from the JSON request body. The field is an array named `anthropic_beta`, and it holds beta names such as `compact-2026-09-04`. A beta name placed in an HTTP header is not where InvokeModel looks. What you learn while prototyping therefore carries over: whichever tool sends the call, the beta name has to end up inside the body.